**Questions and answers: blocked actions in Claude Code background sessions**

**Why did `/install-github-app` print a message and not open?**
A background session lacks its own interactive terminal. While none is attached, commands that need a dialog answer with a message. This covers `/install-github-app`, the `/mcp` settings list, and the MCP server menu's authentication actions. Attach a terminal and they behave normally.

**I attached, and Claude Code still refused. Why?**
Check your version. Releases v2.1.208 through v2.1.212 refused these commands in a background session whether or not a terminal was attached, showing text like `Can't open MCP settings in a background session`. Upgrade, or use a regular `claude` session for the command.

**Can I turn an MCP server off without attaching?**
Yes. Send `/mcp disable <server>` from the peek panel. `/mcp enable <server>` and `/mcp reconnect <server>` work from there too.

**Are blocked writes in a worktree specific to background sessions?**
No. The worktree-isolation guard, which stops operations from reaching the shared checkout, applies to every session isolated in a worktree, whether interactive or background, and to worktree-isolated subagents. It inspects writes and the working directories of commands, resolves symlinks first, and blocks the operation if the path can't be resolved.

**The conversation shows only `Error editing file`. Where is the reason?**
For a file edit that the guard blocked, the conversation view displays just that short line. Press `Ctrl+O` to open the transcript view and read the whole message. A command blocked over an unresolvable working directory prints the explanation in its own output, which closes with `re-run the command from its direct symlink-free path`.